**Why an MCP Registry token needs no repository access**

Source code is never read or written by the MCP Registry, so repository scopes add nothing to a publishing token and should be left off. What the registry, still in preview, does look at is your organization role: it grants an organization's namespace only after confirming that you are an Owner. A Personal Access Token with just enough permission to reveal that role is the right credential for GitHub PAT authentication, saved in the `MCP_GITHUB_TOKEN` secret.